**`error.details.error_code` is absent on the thinking prefix error**

`error.details.error_code` is missing from the Claude API 400 error that a model with preserved thinking, such as `claude-opus-5-6`, returns when the content before a thinking block has changed. The error's type is no help either, since every 400 error carries `invalid_request_error`. That leaves the `message` field. Test it for this phrase and nothing else:

```text
The block is bound to a different conversation
```

Everything around the phrase can be reworded, so a longer match can break. This error is the exception to the general advice against matching on an error's text.